**Q: One of my vendors bills me the identical amount every month. My understanding is that Anthropic's ap-processor skill might flag that as a duplicate but won't remove anything on its own. Is that so?**

That's right. The duplicate check in the ap-processor skill, part of Anthropic's Small Business plugin, surfaces suspected duplicates and does not delete them. The skill's stated reason is your exact case: some vendors legitimately bill identical amounts monthly. Suspected duplicates are presented as pairs, naming where each copy came from, as in the skill's example "emailed 3/2 as PDF, also on the March statement." You, as the owner, decide whether the pair is really the same bill.